**When our quoting API responds, does the customer see that raw output, and is the Claude chat finished at that point?**

Neither, if you follow the car insurance example in Anthropic's customer support agent guide. There, Claude receives the response from the quote generation API tool, synthesizes the information into a natural response, and presents the quote to the user in that form.

The conversation continues after the quote. If the customer has follow-up questions, Claude answers them as needed. It then guides the customer to the next steps in the insurance process and closes out the conversation. When outlining your own ideal interaction, include these closing turns too, so that they become tasks you can prompt and evaluate.